A data scientist has been picking models from a single test score and worries that one number hides too much. Harvey, the legal AI company, offers an example of a wider method. Anthropic's case study on Harvey describes a three-pillar evaluation process that the company used to test models, Claude among them. The first pillar was BigLaw Bench, Harvey's proprietary benchmark of real-world legal tasks, graded for substance and form. The second was testing in real-world product environments. The third was unstructured assessment, carried out by both AI researchers and legal researchers. Under this process a model faced a formal benchmark, use in product settings, and open-ended review from people with technical and legal backgrounds, so the benchmark score was one of three inputs to Harvey's model selection.